Elena's team hosts its code on GitLab. While Claude Code watches her merge request, she keeps switching to the browser to reply to reviewers, mark threads resolved, and restart a flaky pipeline check.

Claude Code's `CodeHost` tool can take on those chores. It posts a comment, resolves a thread, or re-runs a failed GitLab or Azure DevOps check, and it acts under Elena's name, so reviewers see the activity as hers. The tool is available during a `/ship` or `/steward` watch on GitLab, Bitbucket, or Azure DevOps, except when the watch is a limited watch. It requires Claude Code v2.1.348 or later. Check re-runs are specified for GitLab and Azure DevOps, which covers Elena's pipeline. If the tool is missing, she should confirm her version and that her watch is not a limited one.